**Q: I figured the edit tool in Claude Academy's example MCP server would tolerate small spacing differences in the text it's told to replace. Does it?**

It doesn't. The `edit_document` tool uses Python's built-in string `replace` method, so `old_str` must match the document text exactly, including whitespace. The tool takes `doc_id`, `old_str` (the text to find) and `new_str` (the replacement), and it modifies the document in place in `docs`, the server's in-memory dictionary:

```python
@mcp.tool(
    name="edit_document",
    description="Edit a document by replacing a string in the documents content with a new string."
)
def edit_document(
    doc_id: str = Field(description="Id of the document that will be edited"),
    old_str: str = Field(description="The text to replace. Must match exactly, including white space."),
    new_str: str = Field(description="The new text to insert in place of the old text.")
):
    if doc_id not in docs:
        raise ValueError(f"Doc with id {doc_id} not found")

    docs[doc_id] = docs[doc_id].replace(old_str, new_str)
```

This code targets version 1 of the MCP Python SDK (`"mcp[cli]<2"`), with `mcp` as the `FastMCP` server.